When a roadmap has to reserve time for a Haiku migration, two dates frame the decision. The older model came out on October 15, 2025, and it will not be retired before October 15, 2026. The model in question is Claude Haiku 4.5, which remains usable under the status Active (legacy). The suggested destination is Claude Haiku 5.5, the current model in the Haiku line, and a move to it is worth considering even though the older version still works.